A step change beyond line-level autocomplete is how Anthropic characterizes "project-level task execution," a phrase that sets tasks carried out at the scale of a project against completion at the scale of a line. For hardware design workflows, Anthropic offers a session on how this looks in practice and why it considers the difference so large. The topic is the first of the listed learning points in the on-demand webinar "Claude Code for Semiconductor Teams."